A freelance marketer named Tomás looks after Amazon advertising for three outdoor-gear clients. He would like help building campaigns and tuning spending, but he has a firm rule that nothing in a client's account changes until he has looked at it himself.

The Amazon Ads by Markifact plugin in the Claude marketplace addresses both halves of that. According to its listing, Markifact's Amazon Ads MCP (the Model Context Protocol connection the plugin provides) builds three kinds of Amazon campaigns: Sponsored Products, Sponsored Brands and Sponsored Display. It also manages budgets, bids, keywords and targets. On Tomás's rule, the listing is direct: "Every change waits for your approval." So if he used it to raise a bid or add keywords to a Sponsored Products campaign, Markifact says the change would be held until he approved it.